**Q: I'm new to the Claude SDKs and have small Java, PHP, and Ruby apps. Where does the refusal fallback state go in those?**

All three accept it through request options. The state belongs to the client-side refusal fallback middleware, a beta feature that retries refused Create a Message calls on entries from a fallback list.

In Java, create it with `BetaFallbackState.create()` and attach it through `RequestOptions.builder().fallbackState(state)`.

PHP gives you two routes. Build `new BetaFallbackState()`, then pass it either as the `fallbackState` request option or as the constructor's `state`.

Ruby uses snake case for the option key:

```ruby
state = Anthropic::BetaFallbackState.new
# on the request:
#   request_options: {fallback_state: state}
```

Watch the spelling when you move between languages: it is `fallbackState` in Java and PHP but `fallback_state` in Ruby.